**Which companies did Anthropic work with on its approach to AI in retail?**

Anthropic names three in the foreword of "The enterprise AI transformation guide for retail": Shopify, L'Oréal, and Lotte Homeshopping. It says it developed its structured approach to retail AI transformation while working alongside retail leaders like these, so the three are offered as examples. The approach itself runs from laying a foundation, through launching strategic pilots, to scaling what works.